**Q: Two worries before I try Claude Design. Where does my mockup end up after I close the chat, and can my coworkers see it right away? It's going to be rough at first.**

Your design is saved under Artifacts, which you open from the sidebar, so that is where to look when you want to come back to it.

Your coworkers can't see it yet. Other people can't open a Claude Design design until you share it, which gives you room to work through rough versions first. When it's ready, use Share to choose who can open it and whether they can view, comment or edit. The people you invite need a Claude account.